**Q: If I plan thoroughly enough before handing a task to Claude Fable 5, I've covered everything, right?**

Not always, according to the author of "A field guide to Claude Fable 5," published on claude.com on July 6, 2026. The author wrote that planning ahead isn't always enough, for two reasons. Unknowns (gaps between what you gave Claude and the real constraints of the work) can surface deep in implementation, and they can also reveal that the problem should be solved in a different way altogether. The author gave unknowns this much weight because Claude Fable was, in their experience, the first model where the quality of the work was bottlenecked by their own ability to clarify its unknowns.